# Troubleshooting sign-in to a Claude apps gateway

These entries cover problems seen when Claude Code users sign in to a Claude apps gateway through the organization's identity provider (IdP) with OpenID Connect (OIDC).

## Claude Code refuses the gateway, although a firewall hides it from the internet

Look up what the gateway's hostname resolves to. Claude Code turns down a gateway at sign-in whenever the answer is a public IP address, and being unreachable from outside doesn't exempt it. The check is deliberate: gateways can deliver settings to user machines, shell-running hooks among them, so Claude Code guards against an accidental sign-in to a malicious gateway on the public internet.

The usual fix is a private address reached over the internal network or a VPN. On an internal network built on public IPv4 ranges, list one range that includes the gateway and the users' machines together; Claude Code reads the match as a sign of an internal gateway. When neither is possible, contact your Anthropic account team. Keep the gateway off the internet in every case, and on future deployments fix the address before choosing where the gateway runs.

## The IdP rejects PKCE

An IdP that refuses Proof Key for Code Exchange needs `oidc.use_pkce: false` in `gateway.yaml`.

## The environment uses private PKI

Set `oidc.ca_cert_pem`.

## The issuer is on a loopback address

A loopback issuer works only with `CLAUDE_GATEWAY_ALLOW_LOOPBACK=1`.

## Developers are sent to the browser login every hour

The gateway renews sessions silently with refresh tokens. If the IdP is unable to issue them, each expired session means another browser login. Raising `session.ttl_hours` to `8` or `12` spaces the logins out. The cost is that a user who has been disabled retains access until that longer time to live runs out.